**Confirming that an organization's plugin arrived**

After a Team or Enterprise organization rolls out its plugin through claude.ai organization settings and Claude Code managed settings, each surface gets its own check. To see whether the plugin reached member accounts, someone acting as a member looks for it in claude.ai under **Customize > Plugins**, or under **Plugins** when that is what the sidebar offers. To see whether a developer's machine has both the marketplace and the plugin, someone launches Claude Code there and enters `/plugin`.